**My engineering lead agent lists a reviewer and a test writer. Which part of my code decides when each one gets called once the session is up?**

None of it: the lead agent makes that decision. In Claude Managed Agents (beta), you create the session with the delegating agent and an environment, and the subagents don't appear in the call. In Python:

```python
session = client.beta.sessions.create(
    agent=lead_agent.id,
    environment_id=environment.id,
)
```

From there, the lead delegates as needed to the agents in its `subagents.predefined_agents` list, here the reviewer and the test writer. It may also delegate to inline agents, which are unsaved agents that it defines while handing out work. Inline agents are on by default; set `inline_agents` to `{"type": "disabled"}` under `subagents` to stop the lead from delegating to them.